**Jira Cloud workflow endpoints**

`GET /rest/api/3/workflows/search` returns workflow definitions from Jira Cloud. A second endpoint, `GET /rest/api/3/workflowscheme/project`, takes the param `projectId` and reports which workflow scheme that project uses. The endpoint reference of the jira-api skill, part of the jira plugin in Anthropic's claude-tag-plugins repository, groups both with the issue transition endpoints under "Transitions & workflows".

```
GET /rest/api/3/workflows/search
GET /rest/api/3/workflowscheme/project?projectId={projectId}
```